Before porting a Python app from the OpenAI Agents SDK (version 0.9.3) to the Claude Agent SDK, find where it blocks bad messages and bad answers. In the OpenAI SDK, blocking means an exception: a check returns `GuardrailFunctionOutput(tripwire_triggered=True)`, and `InputGuardrailTripwireTriggered` or the output variant is raised. These checks are attached to the `Agent`, as in `Agent(input_guardrails=[...])`. A check on the user's message, which runs at the same time as the agent, carries the `@input_guardrail` decorator. A check on the final answer carries `@output_guardrail`.